**Q: I use Claude Code on both a Mac and WSL. Exactly which paths under `/Volumes` and `/mnt` trigger the mounted drive `rm` prompt?**

The prompt, whose reason reads `Dangerous rm operation on mounted drive path: <path>`, covers these shapes as the target of a recursive `rm` or a `/*` removal:

- Under `/Volumes`: `/Volumes/<drive>` and `/Volumes/<drive>/<name>`, such as `/Volumes/USB/build`.
- Under `/System/Volumes`: `/System/Volumes`, `/System/Volumes/<volume>`, and `/System/Volumes/<volume>/<name>`, such as `/System/Volumes/Data`.
- Under `/mnt`: `/mnt/<name>`, such as `/mnt/data`, plus `/mnt/<letter>/<name>` under a one-letter mount such as WSL's `/mnt/c`, for example `/mnt/c/Users`.

Each placeholder stands for exactly one path segment. Claude Code also lists shapes under `/media` and `/run/media`.